When an agent's work should be scored against a rubric and revised in a loop, the Claude Managed Agents beta has a built-in feature for it. A grader does the evaluating, and the session reports that evaluation in `span.outcome_evaluation_*` events. The feature is called Outcomes. Your client starts it by sending the session a `user.define_outcome` event.